**Postmortem: a chat relay that lost the start of agent replies (Claude Managed Agents, Java)**

**What happened.** A team's Java service forwarded ticket text to a Claude Managed Agents session, which is a run of an existing agent in an environment, and relayed the session's events to a dashboard. Early events were sometimes absent from the dashboard.

**Cause.** The service sent the user message and only afterwards connected to the session's SSE (server-sent events) stream. That stream delivers nothing that occurred before it was opened, so whatever the session emitted in the gap never arrived on it.

**What was already correct.** The send itself was well formed. A user message travels as an event through `client.beta().sessions().events().send(...)`, with the session ID first and an `EventSendParams` second. The text was set with `addTextContent` on a `BetaManagedAgentsUserMessageEventParams` builder, and `addEvent` attached that event to the request. Both classes came from the `com.anthropic.models.beta.sessions.events` package.

**Fix.** The send moved inside the block that opens the stream, which is the stream-first order:

```java
import com.anthropic.models.beta.sessions.events.BetaManagedAgentsUserMessageEventParams;
import com.anthropic.models.beta.sessions.events.EventSendParams;

try (var stream = client.beta().sessions().events().streamStreaming(session.id())) {
    client.beta().sessions().events().send(session.id(), EventSendParams.builder()
        .addEvent(BetaManagedAgentsUserMessageEventParams.builder()
            .addTextContent("Review the auth module")
            .build())
        .build());

    for (var event : stream) {
        // relay the event to the dashboard
    }
}
```

**Follow-up.** The team confirmed its dependency version, because iterating the stream directly in a for-each loop needs Java SDK 3.3.0 or later.